**Anthropic Go SDK 2.11.0**

Version 2.11.0 of the Anthropic Go SDK was released on 2026-11-17. It added:

- beta support for the `billing_policy` request parameter
- the `contract_spend_limit_reached` error code on messages
- the `user_profile_billing_not_authorized` error code
- error codes for linked billing refusals
- webhook events for external key failure and recovery

Only the `billing_policy` support was described as beta.